**Once Anthropic patches a jailbreak I reported, I'm free to blog about it, aren't I?**

Not under the Model Safety Bug Bounty Program. Jailbreaks and vulnerabilities may not be disclosed outside the Program without Anthropic's express consent, and that holds even after they are resolved. The restriction, part of the confidentiality obligations that come with the required non-disclosure agreement, also covers these items unless you have express permission:

- the testing question set
- details about the classifiers and safety mitigations
- information about the models being tested
- the identity of other participants
- any other Program information that isn't expressly permitted

What you can publish freely is that the Program exists and that you are a selected participant.